**Worked example: a Claude plugin from submission to improvement**

Suppose a developer has built a plugin for Claude, meaning a package of MCP connectors, Agent Skills, or both. She uses the directory submission portal that Anthropic announced on September 25, 2026 to get it into the Claude directory.

*Submission.* The moment she submits, the portal auto-validates her work. The check and the safety scan run right away, so any issue surfaces early.

*Approval.* The plugin passes review, but she wants to launch later in the week. That is her call, since a developer with an approved plugin decides when to publish it in Claude.

*First numbers.* With the plugin live, usage analytics break installs down by product surface and by version. She uses that breakdown to prioritize fixes and features. The discovery analytics tell her how often her listing is viewed and which searches bring people to it, and she refines the listing to reach new users.

*A richer version.* For her next release she looks at what Claude supports. As of the announcement, that was the latest MCP spec, commonly referred to as MCP 2.0, which includes a stateless core. Two MCP extensions can improve how her plugin feels to use. MCP Apps provides interactive UI inside chat, and Enterprise Managed Auth provides zero-touch OAuth for enterprise users. She does not plan around further extensions yet, because Anthropic said only that support for more MCP features and extensions was coming soon.